A sales engineer travelling with a borrowed laptop has a design open in a browser tab and asks Claude to pull the mass of a housing that a colleague saved last week.

The Fusion backend of the Claude for Manufacturing plugin cannot do this. It performs real-time modeling and command-based operations against whatever design is currently open in the Fusion desktop app, and it does not work with Fusion's web client at all. It also has no server-side fetch path, meaning there is no way to reach a Fusion document that is not open in front of the person running the skill. To get the number, someone has to run the skill on a machine with the Fusion desktop app and open the housing's document there first.